**Q: I run with telemetry disabled, so Claude in Chrome asks for permission through the Chrome extension's own prompts, not Claude Code's. That's still how it works, isn't it?**

No, that was the earlier behavior. Sessions with telemetry disabled previously used the Chrome extension's own prompts, but Claude Code 2.1.251 changed Claude in Chrome so that browser actions always go through Claude Code's permission checks.

"Always" includes your case: a session with telemetry disabled is covered too. On 2.1.251, whether telemetry is on or off no longer decides where browser actions are checked, because Claude Code's permission checks handle them in both kinds of session.